# Design note: request logging for beta resources in the Anthropic TypeScript SDK

**Context.** Our service calls three beta resources through the Anthropic TypeScript SDK: memory stores (`client.beta.memoryStores`), user profiles (`client.beta.userProfiles`) and skills (`client.beta.skills`). We want log entries labelled create, read, update or delete. The first draft derived the label from the HTTP verb alone and treated every POST as a create.

**Problem.** Updates in these resources are POST requests, not PUT or PATCH. `memoryStores.update(memoryStoreID, { ...params })` posts to /v1/memory_stores/{memory_store_id}, the path that `retrieve` reads with GET, and both return a `BetaManagedAgentsMemoryStore`. In the same way, `userProfiles.update(userProfileID, { ...params })` posts to /v1/user_profiles/{user_profile_id} and returns a `BetaUserProfile`.

**Decision.** The label is derived from the verb together with the path.

| SDK method under `client.beta` | Request | Return type |
|---|---|---|
| `memoryStores.create` | POST /v1/memory_stores | `BetaManagedAgentsMemoryStore` |
| `memoryStores.list` | GET /v1/memory_stores | `BetaManagedAgentsMemoryStoresPageCursor` |
| `memoryStores.update` | POST /v1/memory_stores/{memory_store_id} | `BetaManagedAgentsMemoryStore` |
| `userProfiles.create` | POST /v1/user_profiles | `BetaUserProfile` |
| `userProfiles.list` | GET /v1/user_profiles | `BetaUserProfilesPageCursor` |
| `userProfiles.update` | POST /v1/user_profiles/{user_profile_id} | `BetaUserProfile` |
| `userProfiles.delete` | DELETE /v1/user_profiles/{user_profile_id} | `BetaDeletedUserProfile` |
| `skills.create` | POST /v1/skills | `BetaSkill` |
| `skills.retrieve` | GET /v1/skills/{skill_id} | `BetaSkill` |
| `skills.list` | GET /v1/skills | `BetaSkillsPageCursor` |
| `skills.delete` | DELETE /v1/skills/{skill_id} | `BetaDeletedSkill` |

Among these rows, a POST to the bare collection path is a create, and a POST to a path that ends in the resource's ID is an update.

**Exception.** Skills get no update label, because `client.beta.skills` has only `create`, `retrieve`, `list` and `delete`. Any shared wrapper interface that we write must therefore make its update operation optional.